Before posting a solution to a hard inequality problem, a contest problem setter wants it checked both for general soundness and for specific known kinds of error. She runs the math-olympiad plugin for Claude Code, from the anthropics/claude-plugins-official repository, on Opus.

The Opus defaults in `model_tier_defaults.md` combine two layers of checking. There are 5 general verifiers with a threshold of 4 confirms or 2 refutes. On top of them, the skill assigns one dedicated verifier to each pattern listed in `verifier_patterns.md`, where a pattern is a targeted check on the proof. That adds 12 targeted attacks. The two layers share a tally: any pattern-specific `HOLE FOUND` result counts toward refute. A flaw caught by one of the dedicated pattern verifiers therefore adds to the same refute count as an objection from a general verifier.